Recruiter Amara wants her hiring tracker to show interviews that candidates have booked, see who is attending, and change or remove a booking. The developer on her team asks what access that means in Zoom's terms.

Zoom Scheduler's scheduled events endpoints cover this. The granular OAuth scopes for them, the permission strings listed per API endpoint, appear in the Zoom plugin's reference in Anthropic's `knowledge-work-plugins` repository:

```
scheduler:read:scheduled_event            Get scheduled events
scheduler:update:scheduled_event          Patch scheduled events
scheduler:delete:scheduled_event          Delete scheduled events
scheduler:read:list_scheduled_events      List scheduled events
scheduler:read:scheduled_event_attendee   Get scheduled event attendee
```

Each scope can also take an `:admin` suffix, for example `scheduler:delete:scheduled_event:admin`. Three distinct read scopes exist: get, list and attendee. The list scope uses the plural `list_scheduled_events`, while the others use the singular `scheduled_event`. Amara's tracker calls all five endpoints, so it needs all five scopes.